**Timeline: INC-2013, a fictional incident thread in Anthropic's oncall-kit repository**

The GitHub repository anthropics/oncall-kit contains a test fixture at `test-fixtures/corpus/threads/INC-2013.md`. Its heading reads "INC-2013 — 2026-05-10 (FICTIONAL — test fixture)", so the incident, the engineer and the timings below are invented and describe no real outage. The thread runs in this order.

1. At 16:52 on 2026-05-10, an account named alerts-bot posts that the `mq-depth` alert is firing and points readers to #ci-alerts.
2. An engineer, Priya Shah, picks it up with "on it."
3. Her first guess is that upstream CI (continuous integration) is slow. She rejects it because pipeline durations are normal, and she turns to the coordinator.
4. She looks at the `mq.depth` metrics panel and searches the coordinator's logs with this command:

```
grep 'lease\|lock' coordinator.log
```

5. Using the releases feed, she checks whether a deploy touched the coordinator during the window in question.
6. She states the root cause: "queue depth growing: giant PR serialized batches."
7. Her fix is recorded as "split batch config."
8. In a message stamped +29m, she reports that metrics are back to baseline and resolves the incident.

The repository that holds this file is the On-Call Kit, which puts Claude in a team's incident channel. When an alert fires, Claude investigates and posts a first-pass diagnosis with a link behind every claim, and a human decides what to do. The kit is a reference implementation, which Anthropic does not maintain, and it does not accept contributions. In INC-2013 itself, the only participants are alerts-bot and Priya Shah.